`MerchantAgentConfig` is the configuration object that a deployment constructs for the merchant agent, the Claude-based back-office agent in Anthropic's anthropics/commerce-agents repository. Its definition is in `config.py` of the `merchant_agent` package. It holds:

- analysis settings and budgets
- the `enable_*` system switches
- guardrail limits
- approval
- `stage_shows_preview`
- grounding lexicons